Kenji, a data analyst at a game studio, runs Claude agents through the studio's Google Cloud project. One helper thread has finished summarizing player reviews, and he wants to shelve it from his terminal, where he already uses `gcloud`.

Archive Session Thread, in the Managed Agents beta, is available on Google Cloud (Anthropic managed). It archives a single execution thread within a session. The curl command is:

```bash
curl https://claude.googleapis.com/v1/projects/$ANTHROPIC_GOOGLE_CLOUD_PROJECT/locations/global/workspaces/$ANTHROPIC_GOOGLE_CLOUD_WORKSPACE_ID/invoke/v1/sessions/$SESSION_ID/threads/$THREAD_ID/archive \
    -X POST \
    -H 'Content-Length: 0' \
    -H 'anthropic-version: 2026-10-21' \
    -H 'anthropic-beta: managed-agents-2026-04-01' \
    -H "Authorization: Bearer $(gcloud auth application-default print-access-token)"
```

Kenji supplies four values in the URL: the project, the workspace ID, the session ID and the thread ID. The POST carries no body, which `Content-Length: 0` declares, and the shell fetches the bearer token by running the `gcloud` command inline.